**Updating the inbox after a batch archive**

After old newsletters are archived, the inbox is refreshed. In the email-agent demo from the `claude-agent-sdk-demos` repository, the TypeScript handler for the archive-old-newsletters action steps through the found emails one at a time, running `await context.archiveEmail(email.message_id)` on each. On success it returns a `data` object with the total in `archivedCount`, the age threshold in `daysOld` and the three newsletter names in `sources`. The field in that same result that asks for the inbox refresh is `refreshInbox: true`.